A manager may want briefings from direct reports and an executive assistant to share one format, and may want whoever covers for them to begin Monday equally informed. In Claude Cowork, the way to get there is to share the manager's customized version of `/start`, the Productivity plugin skill that writes per-meeting briefs. The skip list, the prep tiers and the agenda format travel with it.